Delegation in a Claude Managed Agents multiagent session (beta) has a fixed overhead. Each time the coordinator agent hands a job to a subagent, the session pays for a round-trip, and the coordinator has to brief the subagent again because the subagent cannot see its conversation. Small single-step tasks are therefore a poor fit. Correcting one typo in one file is an example of a job that is too small to justify that cost.